Staying on a 4-series model is possible when a Messages API loop or a Claude Agent SDK agent moves to managed infrastructure, provided the model is one of these: `claude-haiku-4-5-20251001`, `claude-sonnet-4-6`, `claude-opus-4-5-20251101`, `claude-opus-4-6`, `claude-opus-4-7` or `claude-opus-4-8`. That list is the complete 4-series support in Claude Managed Agents, which is in beta and also accepts 5-series and preview models.